`anthropics/claude-quickstarts` is the GitHub repository that contains the reference implementation of Claude's computer use tool, the client-side tool for desktop control by screenshot, mouse, and keyboard. The implementation lives in the `computer-use-demo` directory, is complete, and is based on Docker. It serves as a way to get started with the tool. The address is:

```
https://github.com/anthropics/claude-quickstarts/tree/main/computer-use-demo
```